**We moved our Windows PCs to Claude Desktop's built-in SSH client and now SSH connections fail. I assumed the old client path setting would just be ignored. Isn't it?**

Not in every case. `sshTransport` is the key that chooses Claude Desktop's SSH client, and `sshClientPath` names a specific client program. If `sshTransport` is `builtin` and the `sshClientPath` value starts with `%LOCALAPPDATA%\`, SSH connections fail. The fix is to remove `sshClientPath` altogether. Look at the value that your Windows devices actually receive, which comes from the bootstrap server or the Enterprise Admin Console if you use one, and delete the key there as well as in the registry.